Every two seconds, a shell loop written by a developer at a ferry operator polls the timetable agent's readiness probe, in the hope of spotting a rejected model credential quickly. Polling that fast doesn't change how often the server itself tests the credential.

On a self-hosted Claude Managed Agents server, that pace comes from `health.check_interval` (`CMA_HEALTH__CHECK_INTERVAL`). It sets how often the server checks its inference credential, the one used for model calls, on behalf of the readiness probe. The default is `60s`, and the shortest allowed value is `5s`, so a two-second check isn't available.

```yaml
health:
  check_interval: 5s
```

Durations need a unit, as in `5s`, `30s`, or `1h`. After editing the file on Docker Compose, run `docker compose restart cma-server` and confirm that `docker compose ps cma-server` shows `healthy`.